**Let members add their own connectors**

**Let members add their own connectors** is a switch on the Config page in Claude for Government, and it starts in the off position. It decides whether end users can add local MCP (Model Context Protocol) servers of their own in Claude Desktop, which they do under **Settings**, then **Developer**. Turning it on has a security consequence: a local MCP server runs as a program under the user's own account, confined by neither the sandbox virtual machine nor the Code session sandbox.